**What are all the different ways I can actually get to Claude? I've only ever used the website.**

The website you've been using is one of five interfaces for Anthropic's Claude. The full set looks like this:

1. Chat, which is the interface at claude.ai
2. Claude for iOS
3. Claude for Android
4. Claude Desktop
5. The Claude Console / API

Two of these, the iOS and Android versions, cover phones running those systems. If you decide to try the fifth option, know that the API and Console are paid for separately, even when you already hold a paid Pro, Max, Team, or Enterprise subscription.